# Exercise Set: Pricing a Day of Claude Opus Traffic

**Background.** Anthropic charges for Claude tokens in five categories, each quoted in USD per MTok (million tokens): base input, writes of a prompt prefix to the 5-minute prompt cache, writes to the 1-hour prompt cache, cache hits and refreshes, and output. One rate covers both hits and refreshes, since reading a cached prefix also refreshes it.

**Exercise 1.** Price the usage below on Claude Opus 5.6 and on Claude Opus 4.8, holding token counts fixed.

| Category | Usage | Opus 5.6 rate | Cost | Opus 4.8 rate | Cost |
| :-- | :-- | :-- | :-- | :-- | :-- |
| Base input | 2 MTok | $4 | $8 | $5 | $10 |
| 5-minute writes | 1 MTok | $5 | $5 | $6.25 | $6.25 |
| 1-hour writes | 0.5 MTok | $8 | $4 | $10 | $5 |
| Hits and refreshes | 30 MTok | $0.20 | $6 | $0.50 | $15 |
| Output | 1.5 MTok | $20 | $30 | $25 | $37.50 |

*Answer:* $53 on Opus 5.6 and $73.75 on Opus 4.8. Claude Opus 5.5 would also total $53, while Claude Opus 5, 4.7, 4.6 and 4.5 share the Opus 4.8 rates.

**Exercise 2.** Output is the largest line although it has fewer tokens than base input. Why?

*Answer:* On every model in Anthropic's price list, an output token costs five times a base input token.

**Exercise 3.** Base input is 20% cheaper on Opus 5.6, yet cache reads are 60% cheaper. Why?

*Answer:* The cache read multiplier varies by model. Opus 5.6 and 5.5, along with Claude Sonnet 5.6 and 5.5, read at 0.05x base input. Claude Fable 5.2 and 5.1 and Claude Mythos 5.2 and 5.1 read at 0.025x. Everything else, Opus 4.8 included, reads at the standard 0.1x.